Yesterday a developer on a travel-booking team finished setting up the `ant` CLI against the company's self-hosted Claude Managed Agents server. This morning she opened a fresh terminal window and wondered whether anything has to be repeated.

One command does. After `cma-server-admin login` signs her in through the identity provider, `ant` is pointed at the server by the environment variable `ANTHROPIC_BASE_URL`. She keeps one terminal for this server and sets the variable there to the URL that `login` used:

```bash
export ANTHROPIC_BASE_URL=https://cma.example.com
```

Every new terminal needs that same command, including this morning's. The step matters because without the variable `ant` can send a request to `api.anthropic.com` instead of her server, even with the `cma-server` profile passed or activated. The terminal stays reserved for this server because Claude Code and `docker compose` read the same variable.